**Q: Tool search, prompt caching, context editing, programmatic tool calling: pick one?**

You don't have to. On Claude Platform these four can be combined, since each handles its own piece of the tool context problem.

Take a long-running agent. Tool search, which loads tools on demand, means fewer tool definitions enter the context. Prompt caching then spreads the cost of the definitions that remain over many requests. As the conversation lengthens, context editing trims tool results that have gone stale. Programmatic tool calling covers yet another part: it turns a chain of tool calls into one script, cutting the roundtrips of `tool_result` blocks that return each output to Claude.